**We run Snowflake. I saw it named among the included warehouse servers for the finance plugin in Anthropic's knowledge-work-plugins repo, so it's fully configured already?**

Not quite. For the data warehouse category, which the plugin's files refer to as `~~data warehouse`, the finance plugin includes three servers: Snowflake, Databricks and BigQuery. Snowflake and Databricks, however, are both marked with an asterisk whose note reads "Placeholder — MCP URL not yet configured". Your Snowflake entry is present, but its MCP URL has not been filled in yet, and the same is true of Databricks. BigQuery is the only one of the three without that mark. Beyond the included servers, the plugin names Redshift and PostgreSQL as other options for the data warehouse category.